The key that powers a tabletop-RPG narrator app in production works for everything else, so its developer pasted it into a small tool for viewing flagged player messages. Now each message comes back as "not found," although the IDs are correct.

On Claude Platform, a message read (a Safety Cases API request to read a flagged message) returns a 404 error when it is sent with a Developer API key. The credential that fits is an access token for flagged messages. He should send that token and clear any environment variable that holds a different credential:

```bash
unset ANTHROPIC_API_KEY
unset ANTHROPIC_AUTH_TOKEN
```

If all reads still return 404 with the right token, he should check the requests against the limits on message reads, try again later, and then contact his Anthropic account team.